**"Implement features incrementally"**

"Implement features incrementally" is a test-driven development practice that Anthropic's agentic coding guide recommends for Claude Code. The developer breaks a request into small, testable chunks and has Claude Code write just enough code to make one test pass at a time. The guide's example sequence begins with basic login validation, adds password hashing next, and then moves on to session management.